Docstrings get two items in the Tool Configuration checklist of the Python MCP guide in Anthropic's mcp-builder skill. All tools must have comprehensive docstrings that state explicit input and output types. When a tool returns a dict or JSON, its docstring must also include the complete schema structure of that return value. FastMCP, the high-level server framework in the official MCP Python SDK, generates a tool's description and inputSchema automatically from function signatures and docstrings.